**Design note: what each side holds in Okta federation with the Claude API**

Workload Identity Federation (WIF) with Okta divides configuration between two systems, and each has prerequisites. The Okta organization must have API Access Management enabled, because custom authorization servers depend on it. Whoever configures Anthropic needs Claude Console permission to create service accounts, federation issuers and federation rules. The workload itself must be able to request a token from Okta's `/v1/token` endpoint and reach `api.anthropic.com`.

Okta holds the identity. An **API Services** app integration (OIDC, machine-to-machine), created in the Okta Admin Console, generates a Client ID that you should note. The default or a new custom authorization server supplies the audience, scope, access policy and any custom claims.

Anthropic holds two resources that refer to those Okta values. The federation issuer points at the authorization server, for example `{"name": "okta-prod", "issuer_url": "https://acme.okta.com/oauth2/aus1a2b3c4d5e6f7g8h9", "jwks": {"type": "discovery"}}`. Discovery means that Anthropic finds the JWKS (signing keys) through the `jwks_uri` listed in Okta's `.well-known/openid-configuration`.

The federation rule carries the Client ID as `subject_prefix` and targets a service account:

```json
{
  "name": "okta-pipeline",
  "issuer_id": "fdis_...",
  "match": {
    "subject_prefix": "0oa1b2c3d4e5f6g7h8i9",
    "audience": "https://api.anthropic.com"
  },
  "target": { "type": "service_account", "service_account_id": "svac_..." },
  "workspace_id": "wrkspc_...",
  "oauth_scope": "workspace:developer",
  "token_lifetime_seconds": 600
}
```

Matching on a value other than the Client ID touches both sides: the claim is added to the access token under the Okta server's **Claims** tab, and the rule matches it with the `claims` map or a Common Expression Language (CEL) `condition`.